# Worked example: an iOS alert that lists Zoom AI Companion features

An iOS app embeds Zoom meetings with the Zoom Meeting SDK and wants to tell users which features of AI Companion, Zoom's in-meeting AI, are active. The AI Companion reference in the meeting-sdk skill of the Zoom plugin for Claude (anthropics/knowledge-work-plugins) gives this Swift pattern, in which `getAIController()` supplies the AI Companion controller:

```swift
func showAICompanionInfo() {
    guard let aiController = getAIController() else { return }
    
    var features: [String] = []
    
    if aiController.isFeatureAvailable(.smartSummary) {
        features.append("Meeting Summary")
    }
    if aiController.isFeatureAvailable(.smartRecording) {
        features.append("Smart Recording")
    }
    
    if !features.isEmpty {
        let message = "AI Companion features active: \(features.joined(separator: ", "))"
        showAlert(title: "AI Companion", message: message)
    }
}
```

Smart Summary auto-generates a meeting summary, and Smart Recording highlights key moments in a recording. Tracing the function gives these results:

1. With both features available, an alert titled "AI Companion" reads "AI Companion features active: Meeting Summary, Smart Recording".
2. If only `.smartSummary` is available, the message is "AI Companion features active: Meeting Summary".
3. When neither check passes, `features` stays empty and no alert appears.

The code does not decide which case occurs. According to the reference, the features depend on account and meeting settings.

Suppose that a user sees "Meeting Summary" in the alert and wants the transcript too. The app has to look outside the Meeting SDK, which the reference says has no transcript access. It points to RTMS for real-time transcripts, and to the Zoom REST API for summaries and transcripts after the meeting.